`BetaCurrency` and `BetaMonetaryAmount` live directly in `anthropic::types::beta` in the Anthropic Rust SDK, one level above the `sessions` module. The session types used with them for Claude Managed Agents (beta), namely `SessionCreateParams`, `BetaManagedAgentsBudget` and `BetaManagedAgentsSessionAsyncToolsParams`, come from `anthropic::types::beta::sessions`. `BetaMonetaryAmount` carries the budget amount, which is in cents ("500" is $5).

```rust
use anthropic::types::beta::{BetaCurrency, BetaMonetaryAmount};
use anthropic::types::beta::sessions::{
    BetaManagedAgentsBudget, BetaManagedAgentsSessionAsyncToolsParams, SessionCreateParams,
};
```